**Should I open a vendor ticket for every `webhook_error`?**

*A third party runs our AI security server, and I've been forwarding them anything with that label.*

Look at the error type first. In the **Recent errors** list for Claude Enterprise Inference hooks, the `webhook_error` category covers problems with your endpoint or with the connection to it. A network problem on Anthropic's side can therefore appear as `DlpWebhookTransportError` · `webhook_error`, with your vendor's server working correctly.

The other category is clearer. `DlpWebhookRelayError` · `relay_error` marks a failure inside Anthropic's systems, and your server usually wasn't contacted, so the vendor may have no record of it. Relay errors don't count toward the circuit breaker, the mechanism that stops enforcement after sustained failures attributable to your server.